**Why did my model update fail with a 400 when my agent has an advisor?**

*I'm moving a Claude Managed Agents agent to a newer model. It has an advisor set up. Can I change the main model now and sort out the advisor afterward?*

Only if the current advisor already pairs with the new model. In Claude Managed Agents (beta), an advisor is a second model that the agent consults, and the agent's model and the advisor's model must form a valid pair once the update is applied. An invalid pair gets a 400 error from the API.

When the existing advisor isn't compatible with the model you're moving to, a two-step change won't work. Put the advisor's new model in the same update that changes the agent's `model`, so the resulting combination is valid.